**Chat and session tags (beta): scope of the feature**

A chat or session tag marks work that sits outside any claude.ai project. It applies to chats, to Claude Code sessions and to Cowork sessions. Once that work carries a tag, such as a cost code, a Usage and Cost Analytics API report can add it up by tag together with project work. Reports of this kind are a beta feature for eligible Claude Enterprise organizations, and their beta header is `analytics-usage-cost-2026-08-24`.